**Q: A policy in one of the desk_agent tasks was reinstated shortly before the loss. I assume that counts toward Acme's 30-day fraud indicator, since coverage just restarted?**

It doesn't. In the desk_agent eval in anthropics/claude-cookbooks, step 9.9 of the fictional Acme Insurance manual lets only two kinds of date feed the 30-day indicator of the fraud score: the policy inception date, and "limits increased" entries in the policy's change log. Each of those is counted from the date printed. A reinstatement after a lapse is explicitly left out. The reinstatement date does matter in step 9.1, where a loss on or after it is covered, but it adds nothing under this indicator.